A developer building a tutoring app in Go notices that every new student chat produces another identical assistant definition on Claude Platform. Her code sends the same name, model and instructions each time a lesson begins, and the copies pile up.

Claude Managed Agents is designed for reuse. An agent is a persistent object that holds the model, system prompt and tools, and a session is one run that refers to it. She calls `client.Beta.Agents.New` in the Anthropic Go SDK once, stores the returned ID, and passes that ID to each later `client.Beta.Sessions.New` call:

```go
session, err := client.Beta.Sessions.New(ctx, anthropic.BetaSessionNewParams{
    Agent: anthropic.BetaSessionNewParamsAgentUnion{
        OfString: anthropic.String(storedAgentID),
    },
    // remaining session fields omitted
})
```

Here `storedAgentID` is the value of `agent.ID` that she saved after the single create call. All of the app's lessons now share one agent.